**Typing a word that contains your Escape sequence in Claude Code**

If you mapped `jj` to Escape in Claude Code's vim editor mode, you can still type those two letters literally by pausing between them. Only a second keypress inside one second triggers the switch to NORMAL mode, and that switch erases the first letter and never adds the second. Waiting longer, or pressing some other key next, leaves what you typed in place. This timing applies to sequences defined in `vimInsertModeRemaps`.